**`--callback-url` and `MCP_OAUTH_CALLBACK_URL`**

The `--callback-url` flag and the `MCP_OAUTH_CALLBACK_URL` environment variable override the OAuth callback URL of the MCP Inspector CLI and TUI. The URL must bind a loopback host: `localhost`, `127.0.0.0/8`, or `[::1]`. The listener receives the authorization code over plaintext `http`, so a non-loopback host is rejected with an error, and no flag overrides that check.

```sh
export MCP_OAUTH_CALLBACK_URL=http://localhost:6276/oauth/callback
```